`memory_store` cannot be left out of a dream's inputs in Claude Managed Agents. A dream is the research preview job on the Claude API that rebuilds agent memory from a store plus past sessions, and it expects the store to exist already. When transcripts are all you have, create an empty memory store first. Pass that new store's ID as `memory_store_id` alongside the `sessions` input.